**"From" headings: where to start and where to stop**

Each "From" heading in Anthropic's upgrade instructions for self-hosted Claude Managed Agents collects the changes tied to one earlier release. Work begins at the first heading, "From 0.18.0", and ends once the heading for the installed release is done. Two defaults apply to every item unless the item itself states something different. The change is made ahead of the maintenance window, and it goes only into the files of the new release. The second default exists because the old release refuses to start when it's given a setting that it doesn't support.